**Post-migration testing for Claude Enterprise custom roles**

Post-migration testing is the round of checks an admin runs after moving Claude Enterprise members to the "Custom" role. It covers the restricted state, in which a member who should lack a feature sees it greyed out, and the granted state, in which a member who should have it sees it working normally. Three edge cases belong in it as well: members in multiple groups, members with no group, and new members joining via SSO (single sign-on).